Before trusting a comparison between a new law and her company's practices, a general counsel asks a fair question: where does Claude get its picture of what the company does now?

The reg-gap-analysis skill in the privacy-legal plugin (Anthropic's claude-for-legal repository) tells Claude to load the current state from this file:

```
~/.claude/plugins/config/claude-for-legal/privacy-legal/CLAUDE.md
```

Three parts of it matter. `## Privacy policy commitments` holds what the company has publicly promised. `## Regulatory footprint` holds what already applies to it. The systems list under `## DSAR process` (DSARs are data subject access requests) shows what the company actually does operationally. The diff also draws on the practices documented in PIAs, the privacy impact assessments the team has written.

So the general counsel can see that the comparison covers promises, existing obligations and real operations.